**Annotated configuration: a capped advisor, field by field**

The advisor tool lets a lower-cost executor model (the request's top-level `model`) consult a more capable advisor model mid-generation. It is in beta on the Claude API, Claude Platform on AWS and Claude Models on Google Cloud (Anthropic managed), under the header `advisor-tool-2026-03-01`. This Python definition for the Messages API limits how much the advisor may write:

```python
tools = [
    {
        "type": "advisor_20260301",
        "name": "advisor",
        "model": "claude-opus-5-6",
        "max_tokens": 2048,
    }
]
```

**Why the cap sits inside the tool.** The request's own top-level `max_tokens` places no bound on the advisor, and advisor output is the biggest part of what the advisor costs. Only the field shown above sets a hard limit on it. Managed Agents configures the advisor through `advisor` in the agent's `multiagent` block, and that setting offers no `max_tokens` option.

**What the number measures.** Thinking tokens and advice text both count toward the 2048. Each consult gets its own 2048, so a second advisor call within the same request starts with a full allowance.

**Which numbers are accepted.** The floor is 1024. The upper limit is the advisor model's own output cap, and a higher value makes the API return a 400 error.

**Why 2048.** This is Anthropic's recommended starting value. On a hard reasoning benchmark, it shrank mean advisor output roughly 7x compared with no cap, truncated almost no calls and showed no detectable loss of quality. The setting does more than cut text off: the server passes the advisor its remaining-token budget, and the advisor shapes its answer to fit within it. The benchmark was small (n = 40 per configuration), so check the value against your own traffic.